Assign seat tiers to IdP groups is an optional section of the group mappings setup in Claude, used on all plans except single-seat Enterprise. An admin clicks "Add" next to each seat type and selects the matching Identity Provider (IdP) group. A user who isn't in any seat type group is given the highest available seat type by default. Seat type mapping does not apply to single-seat Enterprise, where every provisioned user automatically receives an Enterprise seat, provided one is available in the organization.